During cloud platform setup with the Anthropic Java SDK for Claude, a developer may need the import for Google's credentials class and look for it among the `com.anthropic` packages. The correct package is `com.google.auth.oauth2`, and the class inside it is named `GoogleCredentials`, which gives the following line at the top of a Java file:

```java
import com.google.auth.oauth2.GoogleCredentials;
```